**Why desktop skills and plugins appear in the terminal**

A user of Claude Desktop on third-party (3P) may find their desktop skills and plugins available in a terminal session too. That happens when Claude Desktop is at 20.24353.0 or later, the terminal runs Claude Code 2.1.359 or later, and both share one model provider and account. The administrator's remote managed MCP servers can show up in the terminal as well, except in organizations that use the Enterprise Admin Console. The terminal tool doing this loading is Claude Code.